An engineering director watches her developers wait on one AI coding session at a time and asks whether a tool exists for running several side by side. CodeLayer, a product from the Y Combinator startup HumanLayer, addresses this. It helps teams run multiple Claude agent sessions in parallel, using worktrees and remote cloud workers. On adoption, Anthropic's article of November 17, 2025, "How three YC startups built their companies with Claude Code," reported that since the start of Q4 2025 HumanLayer had closed several large pilots across engineering teams of all sizes to deploy these tools and workflows. The article added that all of it was built with Claude Code.